**`bedrock:CountTokens` for the Claude apps gateway**

`bedrock:CountTokens` is the permission that a Claude apps gateway on Amazon Bedrock must be granted to use AWS's CountTokens API. Claude Code 2.1.295 (October 8, 2026) switched the gateway to that API for token counts, replacing the one-token model request it had used for the purpose. Claude Code's `/context` command and its large file reads rely on these counts.